The maintainer of an open-source library runs Claude from her repository's GitHub Actions workflows. Months ago she pinned the action to an exact release so that nothing would change unexpectedly, and now she wonders whether that pin will cause trouble for auto mode.

It can, if the release is too old. Anthropic announced on December 18, 2026 that auto mode will require server-side safety checks starting February 16, 2027, and that client-side checks will stop working then. For GitHub Actions, the notice gives two acceptable choices: use `@v1`, or use v1.0.298 or later.

She can either switch her workflows to `@v1` or keep an exact pin and raise it to at least v1.0.298. Either edit should be in place before February 16, 2027.